**Q: Partway through a session, my shopping assistant on Claude Sonnet 5.6 should get new rules and lose its refund tool. Must I start a fresh conversation?**

You can stay in the same one. Claude Sonnet 5.6 lets you add system messages partway through a Messages API conversation, which covers the new rules. Changing tools mid-conversation is also possible, in beta.

For the refund tool, use a `tool_removal` block, which is in beta too. Avoid simply deleting the tool from the request. Dropping a tool that way counts as an edit to earlier turns, and such edits return errors by default on Claude Sonnet 5.6. Even when no error comes back, Claude Sonnet 5.6 might keep calling the tool you dropped.